Setup repairs, for an MCP tunnel in Claude Enterprise, count revoking an unused certificate authority (CA) among their actions. The CA is the credential that signs the server certificate, which in turn identifies your proxy to Anthropic. Revocation matters for the tunnel's limit of 2 CAs, since every CA certificate that isn't revoked counts toward it, expired ones included. When the limit is hit, claude.ai shows "Limit of 2 certificates reached", or setup fails.